`create_elasticsearch_bm25_index(db)` is a Python helper in the Claude Cookbook guide "Enhancing RAG with contextual retrieval" (September 13, 2024). It instantiates `ElasticsearchBM25`, indexes `db.metadata`, and returns the object. Here `db` is a `ContextualVectorDB`, the guide's vector store, whose metadata holds each chunk and the context Claude generated for it. Because the keyword index reads that metadata, embeddings and BM25 share the same context.

```python
def create_elasticsearch_bm25_index(db: ContextualVectorDB):
    es_bm25 = ElasticsearchBM25()
    es_bm25.index_documents(db.metadata)
    return es_bm25
```